**New to this: can Terraform upload a skill's files for me, including something that isn't text?**

Yes. The Anthropic Terraform provider's `anthropic_skill` resource publishes a folder of files as a skill, described by one `file` block per file. Each block has a `path`, meaning the file's location within the skill, plus exactly one of two arguments. Use `source` to point at a file on disk, which may be binary. Use `content` for text written directly in the configuration. A block can't set both.

These blocks go inside the resource:

```hcl
file {
  path   = "my-skill/SKILL.md"
  source = "skills/my-skill/SKILL.md"
}

file {
  path   = "my-skill/logo.png"
  source = "skills/my-skill/logo.png"
}

file {
  path    = "my-skill/notes.txt"
  content = "Use metric units."
}
```